Recovering from an `ant apply` that was run in the wrong directory depends on the keys inside the lockfile, according to the runbook for the anthropics/claude-quickstarts self-hosted sandbox demos. Keys of the form `./agents/...` mean that `claude-lock.json` can simply be moved into the demo directory, where the scripts read it. Keys with a longer path call for starting over, with a fresh apply from the demo directory. Before that, the old resources are archived from the lockfile's original location with `ant apply --prune`.